**New hires who sign in and get no seat**

An identity administrator wants new staff placed on the right access level on day one, but two hires signed in and received no seat.

Claude for Government release 2026.11.05.1 changed seating for new members. Group mappings, which link directory groups to seat tiers, began applying at first sign-in for members the directory has already synced with that email. The release also added **New members start here** to Anthropic-managed seat tiers: while it is on, new members in no mapped group start on that tier or get no seat.

Capacity is the thing to check. If the mapped or **New members start here** tier is full, a member who signs in gets no seat, and directory sync (SCIM) doesn't add or re-enable the member. The administrator should confirm that the hires' tier has free seats.